**Where do I paste my API key for the MyChatBot connector? And I assume I have to register on their side before I connect it to Claude?**

There is no key to paste: the MyChatBot connector's listing in the Claude marketplace says "No API keys." A MyChatBot account is required, but you don't have to create it beforehand. When you connect from Claude, the connection signs you in, and it can create an account on the spot if you don't have one yet. Once connected, you can build and run your MyChatBot AI sales agent from the Claude chat.